**What's on the page when Anthropic's Playground plugin for Claude Code builds a playground?**

Three things. A playground made by the Playground plugin is a self-contained HTML file laid out in three parts. Interactive controls sit on one side. A live preview sits on the other side, showing the result as the controls are adjusted. At the bottom is a prompt output, which holds the generated prompt and comes with a copy button. The controls are where the user configures something, the preview is where the user sees it, and the prompt output with its copy button is how the text gets carried back into Claude.